"Visualize," "Quiz me," and "Ask Claude" are the choices in the toolbar that appears when a user selects text in a Claude Academy lesson. Clicking one gets Claude's help with that passage: Visualize turns it into a diagram, Quiz me tests the user on it, and Ask Claude takes a question. On Team and Enterprise plans, an owner must have turned on the Claude in Academy setting.